Talking with Claude from the wrist became possible when Anthropic brought Claude to Apple Watch. The company's changelog tells users, "You can now talk with Claude from your wrist," and files the release under the Voice feature. Its accompanying image shows a watch screen with Claude thinking, along with mic and cancel buttons. The app that provides this is called Claude for Apple Watch.